**Context size on Claude Fable 5 vs. Mythos 5? And is thinking something I turn on?**

The two Anthropic models match on both points. Claude Fable 5 (`claude-fable-5`) and Claude Mythos 5 (`claude-mythos-5`) each have a 1M token context window, the amount of text the model can work with at once. Adaptive thinking is always on for both, so you don't have to enable it. Fable 5 and Mythos 5 are the same underlying model. Fable 5 is open to all customers, while Mythos 5 has safeguards lifted in specific areas and goes to Project Glasswing participants.